**Prompt caching as a cost control (Claude API)**

Prompt caching is the Claude API's cost-reduction feature for requests that carry large context. When that context is cached, the saving can reach 90%. The figure is an upper limit: the price of a cache read differs by model, and reuse depends on the start of the request staying byte-identical from call to call. A request opts in through `cache_control`. In the Python SDK, `response.usage.cache_read_input_tokens` reports how many tokens were served from the cache, and `response.usage.input_tokens` reports the uncached tokens billed at full cost.